**Q: Do I need a mapping table to turn the group IDs in the Claude Enterprise per-user cost report into something the filter accepts?**

No mapping is needed. The legacy `GET /v1/organizations/analytics/user_cost_report` endpoint returns `rbac_group_id`, the RBAC group (team) the usage is attributed to, in the public tagged `rbac_group_...` spelling. The activity resources use that same spelling for this key, so one team has one ID across resources. The value also round-trips: copy it from a response and pass it straight into the `rbac_group_ids[]` filter.

You'll see the field populated only when `rbac_group_id` is in `group_by[]`. Access requires a Claude Enterprise plan and an API key with the `read:analytics` scope; new integrations should use `GET /v1/organizations/analytics/cost`.